A quick chat and a task that runs code or handles files can consume different amounts of a Team plan member's seat allowance, and the code or file task can take more. Anthropic states this about Unified Claude, the combined chat and Claude Cowork experience, in the changelog entry announcing its general availability on Claude Team plans.